A helper function at a ski-resort booking company builds every Claude tool definition from three required arguments: a name, a description and a schema. The developer now wants Claude to be able to hold on while a slow background job finishes, and he is stuck on what description and schema to pass.

With async tools on the Claude Messages API, that job belongs to the wait tool, and its entry has a different shape. In Anthropic's Python example it carries exactly three keys, `type`, `name` and `max_wait_seconds`. It has neither a `description` nor an `input_schema`, whereas each custom tool next to it has `name`, `description` and `input_schema`:

```python
MAX_WAIT_SECONDS = 600

tools = [
    {
        "name": "list_packages",
        "description": "List the packages in the repository.",
        "input_schema": {"type": "object", "properties": {}},
    },
    {"type": "wait_20261101", "name": "wait", "max_wait_seconds": MAX_WAIT_SECONDS},
]
```

He skips the helper for this one entry and appends the dict as written. The model must be one that supports async tools.